**`event_deltas[]`: same parameter, two kinds of stream**

`event_deltas[]` is accepted both by the session-level stream and by each session thread's stream in Claude Managed Agents (beta), and it lets a client preview text as the model generates it. A connection previews only the thread that it is reading. As a result, the session-level stream never carries a child thread's previews, and a subagent's live text requires `event_deltas[]` on `/v1/sessions/{session_id}/threads/{thread_id}/stream` for that subagent's thread.